The exam-forecast skill of the law-student plugin (in Anthropic's claude-for-legal repository) follows a fixed sequence. It takes in the past exams and confirms the sample size. It then analyzes each exam individually. Next it runs a cross-exam pattern analysis to find what is stable and what varies. Finally, it combines those findings with the current syllabus to produce a forecast covering subject weights, format, the professor's hobby horses (topics the professor keeps returning to) and study emphasis.